**"Importing a claude.ai export needs a newer version of this app." So I have to update or reinstall Claude Desktop?**

Despite the wording, neither is needed. This message appears only in versions of Claude Desktop on third-party (3P) before 4.23118.0, and the fix is to let the app download the current Claude CLI binary, the helper program that runs imports and conversations. Close the import wizard, start a new conversation or task, and send any message at all. Wait until Claude replies. That reply may take longer than usual, because the app is downloading the binary in the meantime. Once the reply arrives, open the import wizard again.